**Q: I'm new to React and curious which libraries the Canopy spec picks for things like dragging cards around and drawing charts.**

The Canopy build plan (prompts/canopy/BUILD_PLAN.md in Anthropic's archived riv2025-long-horizon-coding-agent-demo) assigns a library to each job. Drag-and-drop Kanban boards use @dnd-kit/core v6.3.1 together with @dnd-kit/sortable. Dashboard visualizations, namely burndown, velocity and pie charts, use Recharts v3.5.

For the smaller tasks, date-fns v4 handles and formats dates, Lucide React supplies consistent icons, uuid v11 generates unique identifiers, and React Markdown is used for rich text descriptions.